Before his team adds any new tool, an operations lead at a small agency checks who built it and whether anyone has confirmed the builder's identity. A colleague has asked to use an ad-management plugin in Claude, so he looks at its listing.

The plugin, Windsor.ai for Paid Media, is made by Windsor.ai and appears in the Claude marketplace under two categories, Marketing and APIs. Its developer tier is Verified. The marketplace explains the label this way: "Verified plugins come from developers whose identity Anthropic has verified." The label therefore answers his question about identity: Anthropic has verified who the developer of Windsor.ai for Paid Media is.